`task_started`, `task_progress` and `task_notification` are events for following subagent tasks in the Claude Agent SDK for TypeScript. Version 0.2.45 added the `task_started` system message to the SDK stream, emitted when subagent tasks are registered. Version 0.2.47 added a `tool_use_id` field to `task_notification` events, which correlates a task completion with the tool call that originated it. Version 0.2.51 added `task_progress` events, which report background agent progress in real time with cumulative usage metrics, tool counts and duration.